**When a company has several Anthropic organizations**

Several rules for Enterprise Frontier Safeguards (EFS), which is in beta, depend on which organization is meant. This passage takes them in turn for Claude Models on Google Cloud (Anthropic managed).

The first organization to identify is the one on screen. In the Claude Console, **Settings** > **Organization** has a row named **Google Cloud project number**, and it must show the number of your project rather than its ID. A page lacking the row is probably another organization's page.

Next come linked organizations. When you accept the EFS terms, the Compliance API turns on and records activity in your organization and in every other eligible one linked to your Verification Portal (portal.anthropic.com) profile. Linking an organization afterward can give it the Compliance API as well. Having a parent organization works differently: the Compliance API doesn't pass from a Claude Console organization up to its parent or across to the other organizations under that parent.

Workloads with protected health information (PHI) need an organization of their own, with HIPAA readiness turned on, and that organization can't get EFS. HIPAA readiness requires a Business Associate Agreement (BAA) with Anthropic. On two other platforms a BAA rules out EFS, but on Claude Models on Google Cloud (Anthropic managed) a BAA by itself doesn't.

A company that offers EFS to its customers, which takes Anthropic's approval, has one more special case. Access Transparency, the record of Anthropic personnel access to the data it covers, follows different rules in the organization that carries the customers' traffic and nowhere else. For an inventory of the organizations and workspaces that have Access Transparency, the company asks its Anthropic account team.